**The extra 7 days for SSH and WSL Code sessions**

Seven days beyond the configured period is the idle time at which Claude Desktop on third-party (3P) removes a Code session that runs on an SSH host or in WSL. With `codeSessionRetentionDays` at 30, for example, that point is 37 idle days. Pinning doesn't protect the session, and the app's on-device copy of the conversation goes with it. Older sessions already past that threshold can disappear minutes after the configuration arrives, in the first cleanup pass. All of this applies only when `codeSessionRetentionIncludeSshAndWsl` is `true`, a key that needs version 18.19841.0 or later.